To report by mail that someone using Claude is infringing a copyright, the owner addresses the envelope to Anthropic PBC at 548 Market Street, PMB 90375, in San Francisco, CA 94104-5401. The attention line should read "Attn: Legal / Copyright Agent". Alongside this address Anthropic gives the telephone number (415) 326-6303. These are the contact details for Anthropic's Legal / Copyright Agent, used by people who choose mail over Anthropic's notice form.